**Claude for Education: four questions administrators are asked**

**A high school teacher wants to know if Claude for Education is the right product. Is it?**
Claude for Education is focused on universities. K-12 educators should choose Claude for Teachers, which is built for them.

**What administrative features come with a Claude for Education account?**
Administrators can access audit logs, purchase and manage seats, configure custom data retention controls, manage user feedback settings, and disable public projects. Each of these has its own article in the Claude Help Center, and administrators are encouraged to become familiar with them after getting started with the plan.

**Where is data retention and handling explained?**
Anthropic's Privacy Center (privacy.claude.com) holds comprehensive information about a Claude for Education account's data retention and handling, in its collection for commercial customers. The Privacy Center covers three kinds of material: privacy controls information, terms of service details, and FAQs on Anthropic's policies. The steps for setting custom retention are in the Help Center article "Configure custom data retention controls."

**A researcher already has a Claude Free, Pro, or Team account under a university email. How do they get back to it from the Education account?**
If the university has added the researcher to its single sign-on (SSO) application, they can toggle between the two accounts. The control is the profile icon showing their initials, located in the bottom left corner. Clicking it lets them move from the Claude for Education account to the previous account and back again.